**Q: Exact steps to rename an inline (`"source": "settings"`) marketplace whose name Claude Code refuses?**

Follow this order, because removing the marketplace also deletes its settings entry:

1. In each settings file that lists the marketplace under `extraKnownMarketplaces`, give the entry's key and its `source.name` one new plain-ASCII name that doesn't look like an official one. If the marketplace comes from your organization's managed settings, the administrator does this step.
2. Run `claude plugin marketplace remove <old-name>`, or remove the old name in the **Marketplaces** tab in `/plugin`. This also uninstalls its plugins and deletes their data, options, and secrets where it can.
3. Start Claude Code again, in the project's folder if the file is a project's settings file. Then install the plugins from the renamed marketplace.